**A one-to-two-week lag in Claude Desktop releases**

A Claude Desktop device that is typically 7-14 days behind the newest rollout is receiving releases that Anthropic has promoted from the default `stable` channel after testing, usually on a weekly basis. Urgent fixes may come earlier than that rhythm suggests. The cost of the delay is that new features, ordinary fixes and security fixes all arrive later than on `stable`. This is the `staggered` channel, chosen through `releaseChannel`, a key that Linux and Microsoft Store installs are unaffected by.